**Letting srt sessions read a protected profile store on Windows**

An embedding program may deliberately want its sandbox sessions to read a store that Anthropic Sandbox Runtime on Windows (alpha) excludes from the user-profile read grant. No configuration key allows that; the program hands the path to `initialize()` itself. Only reading is opened: the `allowRead` path must be the protected path or sit within it, while write roots and directories above an exclusion stay refused. The call is `SandboxManager.initialize(config, askCallback, false, { dangerouslyAllowReadOfProfileExclusions: [path] })`.